**What does `resolution` mean on a resolved admin request, and why don't my older records have it?**

On the Compliance API `admin_request_resolved` activity (from `GET /v1/compliance/activities`), the optional `resolution` field describes how a member's request was resolved. It can be `"decision"`, `"unspecified"` or null. The value `"decision"` means that an admin of the organization approved or dismissed the request.

Records stored before the field existed omit it, which explains the gap in your older data. Values may also be added over time, so avoid code that fails on an unfamiliar one. The approved or dismissed outcome itself sits in a separate field that is named `decision`.